# Troubleshooting: `/rewind` left some file changes in place

**Symptom.** In Claude Code, you rewound to an earlier point, but a file that changed after that point still has its new contents.

**Background.** Each prompt you send that starts a turn creates a checkpoint, which is a restore point. Claude Code snapshots the files that Claude edits so that you can restore those files. Pressing `Esc` twice or running `/rewind` lets you restore code, conversation, or both.

**Check 1: what did you restore?** Code and conversation are separate choices. To get files back, the restore has to include code.

**Check 2: how was the file changed?** Rewinding doesn't undo a Bash command's changes to a file unless Claude had already used its file editing tools on that file in your conversation. If a shell script rewrote `config.yaml` and Claude had never edited that file with its editing tools, the script's changes remain after the rewind.

**Not the cause: resuming.** Checkpoints are saved with the conversation, so a resumed session can still `/rewind` to them.

## Related question: shortening the conversation instead of undoing it

Two commands can summarize what has been said:

- `/rewind` (or `Esc` twice) can summarize part of the conversation, from a message you select.
- `/compact` manually triggers compaction, the summarization that Claude Code otherwise runs automatically. It accepts an optional focus, as in `/compact focus on the API changes`.

Before compacting, keep in mind that instructions you gave only in conversation may not survive it.